**I've been in maintenance a long time and I'd trust the maker's number over anyone's reasoning. If the manual gives a tolerance and Claude works out something different, am I right that the Claude for Manufacturing breakdown skill sides with the manual?**

You're right. The evidence-sources reference for the breakdown-diagnosis skill, part of Anthropic's Claude for Manufacturing plugin, puts it in one sentence: "A manufacturer's stated tolerance beats an inference every time." Where the manual states a tolerance, that stated figure takes precedence over one that Claude would otherwise infer. This holds even though the manual comes last of the skill's five evidence sources in order of value. Its low place in that list does not weaken a tolerance that the manufacturer has actually written down.